Any C2PA-compatible tool can inspect the Content Credential, a signed metadata manifest, on a supported media file that Claude produced with the Claude API's code execution tool. The open-source c2patool command-line utility is one such option. Several ordinary operations remove the credential: re-encoding, format conversion, taking a screenshot, and running the file through software that strips metadata. Finding no credential on a file is therefore not evidence that Claude had no part in producing it.